**Enterprise Admin API key in the Anthropic Terraform provider**

An Enterprise Admin API key authenticates the `anthropic_beta_claude_tag_*` resources, which call a beta API and manage Claude Tag in Slack for a Claude Enterprise organization. Put those resources in their own configuration or provider block, with `organization_id` pinned to the Claude Enterprise organization. If the key is exported as `ANTHROPIC_API_KEY`, other provider blocks in the same configuration can pick it up. Setting `profile` in each of those other blocks prevents that:

```hcl
provider "anthropic" {
  organization_id = "00000000-0000-0000-0000-000000000000"
  profile         = "platform"
}
```